As design system maintainer at an insurance company, Oskar checks for duplicate patterns often: modals one week, empty states the next. Each time, he gathers the same two documents again, the list of components and the sheet showing which team owns which screen.

For these pattern consistency audits in Claude Cowork, where Claude finds existing surfaces that already solve a design problem and recommends one to reuse, a project removes the repeated step. Oskar creates a project from his design-system folder. The component inventory and the ownership map, files such as `component-inventory.md` and `surface-ownership.csv`, then stay attached for every audit that Claude runs. He can start the modal audit or the empty-state audit with the prompt alone, since both reference documents are already in place.